Two groups of Claude Desktop sessions on an LLM gateway behave as before when an organization loses its Auto mode fallback ahead of February 16, 2027. One is tasks and scheduled tasks in the Claude tab. The other is sessions whose model provider replies that it doesn't perform the review of Claude's actions or has switched it off. Both fall outside Anthropic's early end of Claude Code's built-in safety check, which is possible for gateways that forward requests to the Claude API.